**Q: I've heard the Givebutter app for Claude can show payouts and tell me how a particular event is doing, not only donation totals. Is that right?**

A: That's correct. Givebutter's app in the Claude marketplace, which connects a Givebutter fundraising account to Claude, can look up donations, transactions and payout activity across your nonprofit's campaigns. It also handles performance questions at a narrower level: you can check how one campaign, one event or one fundraising page is performing. So a question about money paid out and a question about a single event's results both fall within the uses that Givebutter lists for the app.